# Choosing between `allow`, `ask` and `blocked` for a plugin tool

In Claude Desktop on 3P, every tool lock in the managed key `orgPluginSettings` carries a `permission` value for one tool on a plugin-provided MCP server. The right value depends on who makes the call and who runs the server.

**To stop a plugin's own code from calling the tool,** choose `ask` or `blocked`. Both halt such calls, with calls to SSH hosts as the exception. Omitting the tool leaves it open, since plugin code can call an unlocked tool with no approval.

**To stop an `mcp_tool` hook from calling the tool,** choose `blocked`, which works when the app itself serves the server, as it does for most servers in the org-plugins folder. In local sessions `ask` and a missing entry stop the hook's call on no plugin server, although in SSH sessions either can stop it. A hook's call to an SSH host's server, or to a plugin server run by Claude Code, is beyond the reach of all three values. What a stopped hook guards can still run.

**To keep a hook working,** remember that some hooks need `allow`.

**To remove the approval prompt on a plugin server that Claude Code runs,** choose `allow`, knowing its limits. The prompt disappears only in the Claude tab, in Manual mode. Users are still asked in Code, and on devices whose own Claude Code settings replace the plugin server lists. A wildcard `ask` or `blocked` outranks the `allow`. Its reach is also wide: it covers that name in every plugin from `allowedPluginMarketplaces`, at any address that `allowedPluginMcpServers` admits.